One question in Tomasz's test set keeps failing, and the overall percentage tells him nothing about why. He needs to see what was asked, what the agent answered and what it thought of the function it was handed.

The Claude Cookbook "Tool evaluation" notebook (Python, published September 10, 2025) writes a block for every task using `TASK_TEMPLATE`. Each block shows the prompt, the ground truth response (the expected answer), the actual response, a ✅ or ❌ marker, and the duration. Tool call metrics appear as JSON, and the agent's own summary of its steps and its feedback on the tools follow:

```python
correct_indicator="✅" if result["score"] else "❌",
tool_calls=json.dumps(result["tool_calls"], indent=2),
summary=result["summary"] or "N/A",
feedback=result["feedback"] or "N/A",
```

When the agent produced no summary or no feedback, that field reads "N/A". Tomasz can find his ❌ entry and read the feedback beside it.